**Where to loosen Claude Desktop's account block**

When Claude Desktop is refusing personal accounts or accounts from other organizations, an administrator has two kinds of remedy: let one additional organization through, or lift the block, either for all devices or for a single one. The settings are in the Enterprise Admin Console. Open **Organization settings > Desktop 3P > Connection** and look under **Desktop sign-in**. The console shows the block's switch and the **Allowed organizations** row only to organizations that have turned the switch on at some point or have a saved list.